**Reference content (Claude Code skills)**

Reference content is the type of Claude Code skill material that adds knowledge for Claude to apply to your current work. Typical subjects are conventions, patterns, style guides and domain knowledge, written in the Markdown body of the skill's `SKILL.md` file. This content runs inline, which lets Claude use it together with the context of your conversation. The other type, task content, gives step-by-step instructions for a specific action instead.